Nikhil is developing an MCP server and never typed any authorization endpoints into his test setup. Everything was found automatically when he first connected. Now he wonders how signing out could know where to send a cancellation request, and whether he has to supply an address.

The MCP Inspector performs revocation using the authorization-server metadata that the OAuth flow stored. This includes metadata that came from discovery, the step in which the Inspector fetches the protected-resource and authorization-server metadata to learn endpoints and supported grants. What was discovered at login is therefore available when Nikhil clears the state in the web client or TUI, provided **Revoke tokens on clear** is not off.

The Inspector revokes a grant only where the endpoint can be shown to belong to the issuer that minted it, meaning the authorization server that issued the grant.